When files are uploaded to a plugin through the Claude Enterprise Plugins API, the contents of that single upload are captured in a record that cannot change afterward. That record is called a plugin version. In a JSON response it can be recognized by two fields:

```json
{
  "type": "plugin_version",
  "id": "pluginver_01Jd5sK2nQ8wE4rT6yU1iO3p"
}
```

The excerpt shows the object type `plugin_version` and the ID prefix `pluginver_`, which differs from the `plugin_` prefix on the IDs of plugins themselves.